**Switching models for one session or for new sessions in Claude Code**

Whether a model choice carried over to new sessions depended on the Claude Code version. From 2.1.153 (May 28, 2026), a selection became the default for new sessions, and a session-only switch required pressing `s` in the picker. Under the earlier behavior introduced in 2.1.144 (May 19, 2026), a selection applied to the current session alone, and `d` was the key that stored a default. The picker in both cases belongs to the `/model` command.